Section 3 of the claude-code-playground Individual Contributor License Agreement (CLA) v2.2, Grant of Patent License, gives Anthropic, PBC and recipients of software it distributes a perpetual, worldwide, non-exclusive, no-charge, royalty-free patent license. It is irrevocable except as Section 3 itself states. Licensees may make, have made, use, offer to sell, sell, import and otherwise transfer the Work, meaning the products the Company owns or manages. The license applies only to patent claims licensable by the contributor that are necessarily infringed by the contribution alone or by its combination with the Work to which it was submitted.